Every time an agent finishes researching a venue, an event-planning tool deducts one credit from the organizer's balance. A few organizers complain of losing two credits for a single job, and the server logs show matching notifications arriving twice.

This is expected with Claude Managed Agents webhooks: an endpoint can receive the same event more than once. Each attempt carries the same top-level `event.id`, which equals the `webhook-id` header, because the ID belongs to the event rather than to the delivery. The handler should dedupe on it before doing anything with side effects. In Python with Flask:

```python
event = client.beta.webhooks.unwrap(
    request.get_data(as_text=True),
    headers=dict(request.headers),
)
if event.id in seen_event_ids:
    return "", 204
seen_event_ids.add(event.id)
```

A repeat is acknowledged with `204` and skipped. The `webhook-timestamp` header is no substitute as a key, since it is re-stamped on every attempt.